**Finding new companies to approach at a small buyout fund**

A vice president at a small buyout fund spends her Mondays on three chores: hunting for companies worth buying, working out whether a colleague has already spoken to them, and writing first emails to their owners. She wants one routine that covers all three.

Anthropic's GitHub repository anthropics/financial-services has a skill for this, named `deal-sourcing`, inside its private-equity vertical plugin. A skill is a file of instructions that Claude follows for a type of task. This one is a private equity (PE) deal sourcing workflow: it discovers target companies, checks the CRM (the firm's record of its relationships) for existing contact, and drafts personalized founder outreach emails. It is meant for sourcing new deals, prospecting companies in a sector, or reaching out to founders. Its file is `plugins/vertical-plugins/private-equity/skills/deal-sourcing/SKILL.md`.